Fullstory autocaptures several kinds of user data, according to its connector listing on the Claude marketplace: clicks, page views, form inputs, console and network errors, and frustration signals. The frustration signals it names are rage clicks and dead clicks. Because this data is captured automatically, the listing says, many questions need no instrumentation at all.